The Chattermill plugin in the Claude marketplace bundles two things. One is the Chattermill MCP server, which a user signs in to with a Chattermill account. The other is a skill called chattermill-best-practices. Both belong to a plugin whose stated purpose is linking an AI agent to Chattermill customer feedback.